**A convenient link that the app won't honor**

Kenji keeps his team's config files in a shared folder that the whole ops group can edit. To manage Claude Desktop on third-party (3P) on Linux, he planned to point `/etc/claude-desktop/managed-settings.json` at a copy there with a symlink.

The app honors this managed file only when the user it configures can't edit it, and it checks both the file and its directory:

- `managed-settings.json` must be a regular file, not a symlink. It must be owned by root, readable by the users it configures, and not group- or world-writable.
- `/etc/claude-desktop` must be a directory, not a symlink. It must be owned by root and not group- or world-writable.

Kenji should copy the file into place as root instead of linking it, keep read access for the app's users, and remove group and world write access from both paths.